Rolling back to extended thinking on Claude Opus 4.6 or Claude Sonnet 4.6 has a timing rule and a side effect. Extended thinking is the deprecated Claude API setting in which `thinking.type` is `"enabled"` and `budget_tokens` fixes how much Claude thinks. The timing rule is to restore that budget between turns of the conversation. The side effect falls on the request sent next, which misses the prompt cache because thinking settings are part of the cached prompt. Neither point applies to Claude 4.7 and later models, since they reject `"enabled"` and have no rollback.